**How do I change the role a service account has in one of our workspaces through the Claude API?**

Use the Update Service Account Workspace Member endpoint. Send a `POST` request to `/v1/organizations/workspaces/{workspace_id}/service_accounts/{service_account_id}`, filling in the ID of the workspace and the ID of the service account whose role should change. The new role goes in the request body as `workspace_role`.

Authenticate with an OAuth access token that carries the `org:admin` scope, because this endpoint does not accept Admin API keys. The call also only works on an explicit membership, and neither the workspace nor the service account can be archived.